Claude Models on Google Cloud (Anthropic managed) offers interleaved thinking, in which Claude reasons about each tool result before continuing, through both the Messages API and Managed Agents. The available models are:

- Claude Fable 5.2, Fable 5.1 and Fable 5
- Claude Mythos 5.2, Mythos 5.1 and Mythos 5
- Claude Opus 5.6, 5.5, 5, 4.8, 4.7 and 4.6
- Claude Sonnet 5.6, 5.5, 5 and 4.6
- Claude Haiku 5.5

On the Messages API, a beta covers Claude Opus 4.5 and Claude Haiku 4.5, provided the deprecated extended thinking is used.